**Q: Transcripts live in sessions, so presumably the ZDR and HIPAA status only concerns session calls. Are creating agents and environments outside it?**

They're inside it. The Claude Managed Agents data-handling status applies to three endpoints, not one:

- `/v1/agents`
- `/v1/sessions`
- `/v1/environments`

For all three, Managed Agents is not eligible for HIPAA. It's also not eligible for zero data retention (ZDR), except for self-hosted Managed Agents under Legacy ZDR. You're right that sessions are the stateful resources whose transcripts persist until you delete them, but the status covers the agent and environment endpoints as well as the session endpoint.